Kenji, a computer science student, is building a browser video room for his university's debate club. He needs chat and screen sharing, and the pile of reference files in front of him gives no obvious starting point.

The video-sdk/web skill in the partner-built Zoom plugin for Claude (anthropics/knowledge-work-plugins repository) names one: the SDK Architecture Pattern document at concepts/sdk-architecture-pattern.md. The skill calls it "your key to unlocking the entire SDK" and says "Read it first!" It also sends the question "How do I implement [feature]?" to that same document.

The document describes a universal pattern for the Zoom Video SDK for Web, Zoom's JavaScript library for custom video sessions. The skill's summary lists five steps: create the client, initialize the SDK, join the session, get the stream, then use features and listen to events. Order matters, since `getMediaStream()` only works after `join()`.